Liam recently became the admin for his agency's Slack setup. A designer reports that Claude answered "Something went wrong starting a session. Try again in a moment." Liam opens the admin settings, ready to swap environments and re-grant repositories until the problem goes away.

He should leave the configuration alone for now. In Claude Tag, this message is the catch-all for session-start failures that don't map to a more specific message. Its cause varies, and it is usually transient. The first step is to have the designer mention Claude again in the same thread before anything is changed, since the retry usually clears it. When Claude can name the cause, it posts a specific message instead, such as one naming a repository that isn't configured or a setup script that exited with an error. Liam then follows the fix for that particular message.